`expires_in()` on `AccessToken` attaches a lifetime to a token in the Anthropic Rust SDK (beta). Inside the async function passed to the client builder's `credentials()`, it is applied only if the `oauth2` token response, `token` below, reports a lifetime:

```rust
let access_token = AccessToken::new(token.access_token().secret());
anyhow::Ok(match token.expires_in() {
    Some(lifetime) => access_token.expires_in(lifetime),
    None => access_token,
})
```

The client caches whatever token the function returns. It fetches a fresh one before the token expires or after a 401 response.